`--cli-version <v>` is an option of `scripts/build_wheel.py` in the anthropics/claude-agent-sdk-python repository. It bypasses the pin, meaning the CLI version recorded in `_cli_version.py` that the script otherwise reads before chaining into `download_cli.py`. The repository's verify skill describes the option as an "intentional escape hatch" and notes that the release workflow does not use it.